`playwright-test.cjs` and `backend-verify.cjs` are the two verification mechanisms for tests of the generated app, the application the agent writes, in the archived Long-Horizon Coding Agent Demo. `playwright-test.cjs` runs the Playwright frontend tests and captures screenshots and console logs to `screenshots/`. `backend-verify.cjs` runs the backend tests by shelling out to `curl`/`aws` CLI commands, then writes `-result.txt` and `-console.txt` files to the same `screenshots/` directory.